**The pre-migration test: three measures**

The test that precedes a move from extended thinking to adaptive thinking on the Claude API uses a sample of real requests, run before any traffic shifts. Three things get compared with the earlier extended thinking results: the quality of the answers, the latency, and the thinking tokens reported in `usage.output_tokens_details.thinking_tokens`. If any sampled response ends with a `stop_reason` of `max_tokens`, raise `max_tokens` or lower the effort level.